**For the Claude Science desktop app, did every setting have to be pushed to each person's config file? I'm thinking of the list of hosts the sandbox may reach and our package mirror.**

Those two are the exception. The sandbox network allowlist and the package mirror can be set a single time for all members under **Organization settings** > **Claude Science**, so you don't need to deliver them through each member's config.toml, the per-member settings file that admins otherwise deploy with an MDM or endpoint tool. This applies to the standalone desktop app, which has closed. Access ended on December 16, 2026, or January 8, 2027 for Enterprise, and Claude Science is now part of Claude.